**`sandbox.py` and `checks.py` in pr-review-crew**

`sandbox.py` supplies three things to the pr-review-crew quickstart in anthropics/claude-quickstarts, where a crew of Claude agents reviews pull requests: the jail for every command, the hook on every tool call, and each step's limits. `checks.py` has a different job. It holds what the quickstart's own code runs, namely each proof, each fix and all the fixes together. A proof here is the failing test that shows a reported bug is real.